**Design note: the message ID log and Access Transparency on an EFS platform**

A platform that serves customers with Enterprise Frontier Safeguards (EFS) keeps a log of message IDs that lets it find the customer behind any message. Two workflows depend on this log.

The first is tracing Access Transparency records. These records arrive in the platform's Compliance API Activity Feed and are not sent directly to customers, so attributing them falls to the platform. The lookup runs in this order:

1. Read the record's `user_profile_id`. If it is present, it identifies the customer.
2. If it is absent, take `resource_details.id`, which is the message ID, and match it against the log.
3. If the record has neither field, it names no customer.

The design should not expect records for everything. On Claude Platform, safety data in a bucket currently gets no Access Transparency record, which means customers' Sealed Safety Data has none in the feed.

The second workflow is preparing Safety Cases for display. A Safety Case associated with one customer's user profile may include messages belonging to other customers. The log tells the platform which customer each message belongs to, so that only messages sent with that customer's user profile are kept before the case is shown to them.

Retrieval of Safety Cases needs its own safeguard. Polling with the `user_profile_id` query parameter limits results to one customer but may leave out a case. Listing unfiltered and comparing `transcripts[].user_profile_id` verifies the result.